**Choosing alert thresholds for slow tool calls in a mixed worker fleet**

An operations team runs self-hosted workers for Claude Managed Agents (beta, header `managed-agents-2026-04-01`) in Python, TypeScript and Go. Each worker claims sessions and calls a wrapped MCP server through an MCP client. None of those clients has a timeout yet, and the team wants to know when a hung call should have ended on its own.

The limit that ends such a call is called a backstop, and it depends on the SDK:

| Worker language | What stops the hung call | Delay |
| --- | --- | --- |
| Python | The worker's tool call limit | 325 seconds |
| Go | The worker's tool call limit | 325 seconds |
| TypeScript | The MCP SDK's default request timeout | About a minute |

Python and Go can share one threshold, since an identical limit governs both. On a Python worker, for example, a call that hangs at minute zero produces its error tool result only once 325 seconds have passed. An alert at two minutes would therefore fire well before the worker gives up on the call, which is useful if the team wants early warning.

TypeScript needs a separate rule. Its cutoff belongs to the MCP SDK, not to the worker's tool call limit, and it arrives after roughly a minute.

A second alert should watch session state. When a session is `idle` with stop reason `requires_action` after the agent called a custom tool, either the call awaits your tool confirmation or no worker or client serves that tool. The alert text should name both causes.